**I'd like a single script to handle both initialization and maintenance on Claude Code's Setup event. How can the script tell which kind of run it's in?**

Read the `trigger` field from the hook's JSON input, which a command hook receives on stdin. Along with the common input fields, a `Setup` hook gets `trigger` set to either `"init"` or `"maintenance"`:

```json
{
  "session_id": "abc123",
  "transcript_path": "/Users/.../.claude/projects/.../00893aaf-19fa-41d2-8238-13269b9b3ca0.jsonl",
  "cwd": "/Users/...",
  "hook_event_name": "Setup",
  "trigger": "init"
}
```

Those are the only two values, so your script can branch on them: install dependencies when it sees `"init"`, and run the cleanup when it sees `"maintenance"`.